To save bandwidth, a birdwatching app will start shrinking photos on the phone instead of on its Python server. The mobile developer ports the calculation that predicts the size Claude resizes an image to, and a few results differ from the server's by one pixel.

Rounding deserves a close look. The Python version derives the shorter side from the longer one like this, where `aspect` is width divided by height and `lo` is the chosen width:

```python
height = max(round(lo / aspect), 1)
```

Python's `round()` sends exact halves to the even neighbor: `round(818.5)` is 818 and `round(819.5)` is 820. The Claude API rounds the same way when it computes resized dimensions. A port that always rounds halves upward would give 819 in the first case. The mobile code needs round-half-to-even in both the fit test inside the search and the final height.